`anthropics/terraform-provider-anthropic` is the GitHub repository that holds the source of the official Terraform provider for Claude Platform, which is in beta. The Terraform Registry publishes that provider under the address `anthropics/anthropic`, and no other provider is official. A provider with a similar name should be turned down, since Terraform runs a provider with the credentials of the person using it.

```hcl
terraform {
  required_providers {
    anthropic = {
      source = "anthropics/anthropic"
    }
  }
}
```